The TLS session, one of three protection layers in a Claude Enterprise MCP tunnel, covers exactly one hop: Anthropic to your proxy. There it prevents networks and systems along the way from reading or changing MCP payloads. It also ensures that a routing fault can't deliver a request to a different customer's proxy. Availability is outside what it guarantees, since a system between Anthropic and your proxy is still able to drop traffic.